# Thinking and effort across four Claude models, side by side

With adaptive thinking, a Claude model decides for itself how much to think, and the developer steers it through the effort parameter. This differs from extended thinking, the manual `budget_tokens` mode found on earlier models.

| Model | Thinking | Default effort | Input / output per MTok |
| :-- | :-- | :-- | :-- |
| Claude Fable 5.2 | Adaptive, always on | `high` | $8 / $40 |
| Claude Opus 5.6 | Adaptive, always on | `medium` | $4 / $20 |
| Claude Sonnet 5.6 | Adaptive, always on | `medium` | $2 / $10 |
| Claude Haiku 5.5 | Adaptive | `medium` | From $0.10 / $0.50 |

The default effort column gives the parameter's default on the Claude API. When a model has no value listed for default effort, it does not support the parameter at all.

On Claude Opus 5.6 thinking is always on, so effort is the control for depth.

Swapping Opus 5.6 for Fable 5.2 with effort left unset changes two things at once: token prices double and the default rises from `medium` to `high`. A fair comparison accounts for both. The swap also moves the reliable knowledge cutoff back from October 2026 to June 2026, while latency stays Moderate and the limits stay at 1M context and 128K output.

Haiku 5.5 is the only row without the always-on label. It is the fastest and least expensive of the four, keeps the 1M-token context and 128K max output, and has a June 2026 knowledge cutoff.